An IT administrator delivers Claude Code policy from more than one managed-settings source. The source with sandbox rules limits domains and read paths to the managed lists, while a higher-priority source says nothing about the sandbox. On an older version he noticed the limits did not seem to apply.

That matches a security bug fixed in Claude Code 2.1.126. Two settings were affected: `allowManagedDomainsOnly` and `allowManagedReadPathsOnly`. They were ignored when a higher-priority managed-settings source lacked a `sandbox` block. Claude Code's changelog marks the fix with the label **Security**.

For this administrator, the step is to move machines to 2.1.126 or later, where a missing `sandbox` block in the higher-priority source no longer causes those two settings to be ignored.